**Decision Guide: Picking a Feature Guide for the Zoom Windows Meeting SDK**

The zoom-meeting-sdk-windows skill is one part of the partner-built Zoom plugin in Anthropic's knowledge-work-plugins GitHub repository. It sorts its documents on the Zoom Windows Meeting SDK by use case, so the right guide follows from what the application must do.

**If the app needs a Custom UI,** there is a choice to make between an SDK-rendered and a self-rendered approach, covered in `concepts/custom-ui-vs-raw-data.md`. The skill also says 13 Custom UI virtual methods must be implemented, and lists them in `references/interface-methods.md`.

**If the app uses breakout rooms,** read `examples/breakout-rooms.md`. The skill identifies 5 roles: Creator, Admin, Data, Assistant and Attendee. The guide goes through creating, configuring, managing, joining and leaving rooms.

**If the app exchanges messages,** read `examples/chat.md`. Beyond sending and receiving, it treats rich text formatting (bold, italic, links), private messages, threading and file transfer events.

**If the app needs speech as text,** read `examples/captions-transcription.md`. Live transcription there includes automatic speech-to-text and multi-language translation. Manual closed captions are covered too, and they are a host feature.

**If the app must save the meeting as a file,** read `examples/local-recording.md` on local MP4 recording. Its topics are the permission request workflow, monitoring of the `zTscoder.exe` encoder, and gallery view vs active speaker.